**From coordinates to forecast periods in two calls**

Turning a latitude and longitude into a forecast takes two National Weather Service API calls in the example Kotlin Model Context Protocol (MCP) weather server. The coordinates go to the `/points/` endpoint, whose response carries the address of the forecast in `properties.forecast`. That address is fetched next, and its `periods` list holds the forecast data. A null address ends the lookup with the error "No forecast URL available". These steps make up the start of the helper `HttpClient.getForecast(latitude, longitude)`, which supports US locations only.

```kotlin
val points = this.get("/points/$latitude,$longitude").body<PointsResponse>()
val forecastUrl = points.properties.forecast ?: error("No forecast URL available")
val forecast = this.get(forecastUrl).body<ForecastResponse>()
```